`running` is the status in which a Claude Managed Agents session is created when its create request includes a non-empty `initial_events` array. The same call that creates the session starts the agent loop, so the session never passes through `idle` on its way in. A client that uses the `idle -> running` transition as its start signal will wait forever, because that transition is skipped. The `status` value on the create response is the thing to check instead.